`SDKResultMessage` is the final result message in the TypeScript Agent SDK, identified by `type: "result"`. The type is a union of two object shapes, called arms. The success arm has `subtype: "success"`. The error arm has one of four `subtype` values, so the field takes five values overall:

```typescript
// success arm
"success"

// error arm
"error_max_turns"
"error_during_execution"
"error_max_budget_usd"
"error_max_structured_output_retries"
```